`canva` is the document format preference in Anthropic's Small Business plugin that delivers a document as a Canva Doc through the Canva connector. Each run creates a new design, named with the date, and the content is placed verbatim. The write rules and content limits come from `shared/artifact-style.md`: a Canva Doc carries no tables, charts or links. When Canva is not connected for the run, the plugin's document format file tells Claude to say so and fall back to the HTML artifact so that the deliverable is not blocked.